**Q: I guessed at the Maven coordinates for Claude's Java library and tried `claude-java` as the artifact. Can someone correct my `pom.xml`?**

The artifact is named after the company, not the model. For the Anthropic Java SDK, which calls the Claude API, the group ID is `com.anthropic`, the artifact ID is `anthropic-java`, and the version to declare is `3.24.0`:

```xml
<dependency>
    <groupId>com.anthropic</groupId>
    <artifactId>anthropic-java</artifactId>
    <version>3.24.0</version>
</dependency>
```

Swap your guessed entry for this block. If you later reach Claude through a cloud platform, you keep this dependency and add that platform's artifact, such as `anthropic-java-bedrock` or `anthropic-java-vertex`, next to it with the same version number.